A legislative aide has been asked whether any state has directed its agencies to check their rules with AI. Virginia has, according to Anthropic's November 2025 article "How three YC startups built their companies with Claude Code." The article reports that Virginia's governor signed Executive Order 51, which mandates that all state agencies use "agentic AI regulatory review." It links the order to the governor's enthusiasm for the work of Vulcan Technologies, a YC S25 startup that had won a contract with the governor's office using a prototype made with Claude. Vulcan's AI-powered regulatory analysis identified redundant and duplicative requirements in the state's regulations. For the aide's memo, the key details are the order's number, 51, and its reach across all state agencies.